Logging and progress notifications in the Model Context Protocol (MCP) are presented differently depending on the type of client application. A CLI application simply prints messages and progress to the terminal. A web application pushes updates to the browser using WebSockets, server-sent events or polling. A desktop application updates progress bars and status displays in its UI. In each case the MCP server emits the notifications and the client chooses the presentation.